**How to prepare a Python project for the newer Claude Managed Agents calls**

Claude Managed Agents is used through a beta header, and several of its conveniences need a recent SDK. The steps below get a project ready for them.

1. **Install a sufficient SDK.** The minimum is `anthropic>=0.118.0` for `initial_events` on `sessions.create`, for `event_deltas` (live text previews) on thread streams, and for `model.effort` (how hard Claude works per inference call). The Claude Cookbook notebook that demonstrates them installs a later release, which satisfies that minimum:

```
pip install -qU "anthropic>=2.0.0" python-dotenv
```

2. **Define the beta header once.** The three features above, along with the optional version on agent update, all ride `managed-agents-2026-04-01`, the standard header for Managed Agents. Keep it in a constant and pass it as `betas=BETAS` on calls such as `client.beta.agents.create`.

```python
import anthropic
from dotenv import load_dotenv

load_dotenv()
BETAS = ["managed-agents-2026-04-01"]
client = anthropic.Anthropic()
```

3. **Start sessions with work attached.** When the first task is already known, supply it through the `initial_events` parameter of `sessions.create`. Creating the session and setting it to work then happen in one request.

4. **Decide whether updates need the version.** `agents.update` no longer has to be preceded by a lookup of the agent's current version, because that value is optional. It serves as a concurrency key for callers who choose to send it, and leaving it out saves the extra round trip.